**What can block an event subscription in Claude Code**

Several conditions keep Claude from subscribing to an event from a Model Context Protocol server in Claude Code. Routing through an LLM gateway blocks it, and so does having feature-flag fetching off or Code Mode on. The session has to be a local, interactive terminal session, the model has to support auto mode, and the user has to be signed in with claude.ai on Pro, Max, or Ultra. Permission modes such as `dontAsk` and `bypassPermissions` also rule it out. These limits belong to MCP events, a public beta feature that requires v2.1.345 or later.